**Preflight checklist for a Python integration with the Claude Tag API**

Work through these items before scheduling any automation against the Claude Tag API, the interface through which your systems change and audit how Claude Tag (Claude as a Slack teammate) is configured in channels and workspaces, including what Claude can access there.

1. **Plan.** Confirm that the organization is on Claude Enterprise. The API is a beta and is offered to no other organizations.
2. **Slack connection.** Check that Claude Tag is set up with at least one Slack workspace or Enterprise Grid.
3. **Key.** Request an Enterprise Admin API key from the primary owner of the organization.
4. **Scopes.** An integration that only reads needs `read:claude_tag`. One that modifies anything also needs `write:claude_tag`.
5. **Environment.** Put the key in `ANTHROPIC_API_KEY`, where the code below picks it up.
6. **Beta header.** Each request has to carry `experimental-claude-tag-2026-10-21`. The SDK and the `ant` CLI add it for you, while an HTTP client of your own must send it on every call.

Then run a read-only smoke test:

```python
import anthropic

client = anthropic.Anthropic()

for workspace in client.beta.organization.claude_tag.slack_workspaces.list():
    print(workspace.id, workspace.slack.workspace_id)
```

Expect one line per connected workspace, with pagination handled by the iteration. Every item is an object of type `slack_workspace`. The first value on a line starts with `slws_` and is the API's own ID for the workspace. The second, such as `T01ABCD2EFG`, is the ID that Slack uses.